**Breaking up one giant dashboard script**

A student's inbox dashboard has grown into one file that parses emails, stores numbers, draws charts and handles buttons. Each new chart breaks something else.

The TypeScript email agent demo in `anthropics/claude-agent-sdk-demos` offers a layout to follow. Its UI State and Components Specification is a design spec, and each of its example use cases combines four parts:

1. One UI state template `.ts` file defines the persistent data, such as `task-board.ts`.
2. Several `.tsx` React components render that same state in different ways, such as `task-kanban.tsx` and `task-timeline.tsx`.
3. Action `.ts` files change or export the state, such as `create-task.ts` or, in the finance example, `export-financial-data.ts`.
4. Listener `.ts` files update the state automatically from emails, such as `task-extractor-listener.ts`.

Because actions and listeners manipulate data while components handle presentation, the student can add another view without rewriting the email parsing.